The "without programmatic access" procedure for Anthropic's MCP tunnel Helm chart (Claude Platform research preview) installs the tunnel stack with credentials the operator prepares. Its steps run in this order:

1. Create the tunnel in the Claude Console and get its token and domain.
2. Generate a CA and a server certificate.
3. Register `data/ca.crt` in the Console.
4. Create the token Secret and the certificate Secret in Kubernetes.
5. Fetch the default `values.yaml` and edit it.
6. Review the manifests rendered by `helm template`.
7. Run `helm install`.